A small team wrote its own browser automation for a recipe-site monitoring service. It can read console output, but it has no support for pressing and releasing the mouse separately or for holding a key down. The team assumed it would have to spell out a setting for every action.

With Claude's browser use tool, only the differences need listing. The `configs` object on the `browser_toolset_20260801` entry is keyed by member name (a member is one operation, such as `left_click`), and any member left out keeps its default. For this executor, the code that runs Claude's calls, four lines are enough:

```json
{
  "type": "browser_toolset_20260801",
  "configs": {
    "read_console": { "enabled": true },
    "left_mouse_down": { "enabled": false },
    "left_mouse_up": { "enabled": false },
    "hold_key": { "enabled": false }
  }
}
```

This turns on console reads, which are off by default, and withholds three members that are on by default.